A finance lead at a startup has agreed to let Claude into the company Slack, provided a monthly cap on spending is saved first. The workspace was connected in claude.ai last week, and an engineer is about to add it to Terraform.

There is a gap to watch. A Slack workspace connected in claude.ai stores `enabled = false` until Claude Tag is launched there. If the engineer applies the Anthropic Terraform provider's `anthropic_beta_claude_tag_slack_workspace` resource without `enabled` in `settings`, Terraform clears that stored value. Clearing it can turn Claude on before that setup has saved a monthly spend limit for Claude Tag.

The provider's documentation says to check the limit in claude.ai, in Settings under Usage. Until the finance lead has confirmed it there, the engineer can keep Claude off with an explicit value:

```terraform
settings = {
  enabled = false
}
```